**Someone gave me a URI for a skill, but it isn't in the server's listing. Is there any way to look it up?**

Call `skills/get` with that URI. In the Model Context Protocol (MCP) Skills Extension, SEP-2640 (created 2026-04-23), `skills/get` returns the entry for a single Agent Skill identified by URI, and that includes skills missing from the `skills/list` results. Such gaps are expected, because servers with large, generated, or otherwise unenumerable catalogs are allowed to return an empty or partial listing. Every server that declares the extension implements `skills/get`, so it is available alongside `skills/list`. SEP-2640 is a Final historical record, so consult the current MCP specification and its changelog for the authoritative requirements.